**Q: Planning to write a background thread that calls Anthropic's OAuth endpoint and renews tokens for our Azure service. Any pitfalls?**

The main one is writing it at all, if you use an Anthropic SDK. With Workload Identity Federation, the runtime flow has three steps: the workload fetches its Microsoft Entra token, exchanges it at `POST /v1/oauth/token`, and calls Claude with the returned access token. The SDK runs the exchange and the refresh loop once you supply an identity token provider, which is `identity_token_provider` in Python.

Your part is the code that obtains the Entra token. Where the SDK option takes a token provider, the SDK invokes that provider again for each refresh, so expect it to be called repeatedly.